# Price sheet with notes: standard and fast mode for Claude Fable 5.2

All figures are USD per million tokens, and the fast mode rows are Claude API prices for Messages API requests.

| Model and mode | Input | Output |
|---|---|---|
| Claude Opus 5.5, standard | $4 | $20 |
| Claude Opus 5.5, fast mode | $8 | $40 |
| Claude Fable 5.2, standard | $8 | $40 |
| Claude Fable 5.2, fast mode | $16 | $80 |
| Claude Mythos 5.2, fast mode | $16 | $80 |

**Two patterns.** Claude Fable 5.2 costs twice what Claude Opus 5.5 costs in the same mode, and its standard rate equals the Claude Opus 5.5 fast mode rate. A job with 3 million input tokens and 1 million output tokens comes to $32 on Claude Opus 5.5, $64 on Claude Fable 5.2, and $128 on Claude Fable 5.2 in fast mode.

**Cache reads.** Claude Opus 5.5 and Claude Fable 5.2 each charge $0.20 for prompt cache reads. Other models have their own figures.

**Other hosts.** Claude Fable 5.2 takes `speed: "fast"` on both forms of Claude Models on Google Cloud, and Google Cloud prices the Google managed one. Claude in Microsoft Foundry offers fast mode for deployments hosted on Anthropic through a `claude-fable-5-2-fast` deployment, with `speed` omitted. Strip `speed: "fast"` in Claude Managed Agents and anywhere fast mode isn't listed for the target model.

**Routing down to save money.** Sending a Claude Fable 5.2 conversation to Claude Opus 5.5 succeeds, but its thinking blocks are dropped, unbilled, and the first turn afterward has higher cost and latency. The reverse move keeps the reasoning.